At a fitness-class platform, Noor leads three developers with different Zoom work. One calls Zoom from the backend, another places a Zoom meeting inside the app, and the third is building a custom video session.

The Zoom plugin for Claude, part of `anthropics/knowledge-work-plugins`, has a routing command for each. The backend developer uses `/build-zoom-rest-api-app`, which routes into Zoom REST endpoints, scopes and resource patterns. Whoever embeds the meeting uses `/build-zoom-meeting-sdk-app`, which routes into embedded Zoom meeting implementation details. The custom video work belongs to `/build-zoom-video-sdk-app`, which routes into custom video-session implementation details.

The command names differ from the folders that hold the skills: they map to `skills/rest-api/SKILL.md`, `skills/meeting-sdk/SKILL.md` and `skills/video-sdk/SKILL.md` respectively.